The scope of the MCP Server Card Working Group covers specification work, a discovery mechanism and documentation. Specification work means SEPs (proposals to change the Model Context Protocol specification) or extensions that define an MCP Server Card and the specific format of its document. The discovery work specifies how a Server Card document is found, with a well-known URL and resource-based discovery named as examples. The documentation consists of specification sections and guidance on authoring and consuming Server Cards.